**I added a saved agent to the subagents list in Claude Managed Agents. That makes it available to workflow plans too, doesn't it?**

It doesn't. In Claude Managed Agents, `subagents.predefined_agents` and `workflows.predefined_agents` are separate lists, and an agent in one list is not added to the other. The first names the saved agents that your agent can spawn as session threads. The second names the saved agents that a workflow run's plan, the program that the agent writes for the run, can use. The separation holds in both directions, so listing an agent under workflows doesn't add it under subagents either. To use the same saved agent in both roles, put it in both lists. Each list accepts at most 20 entries.